**The `BetaFallbackState` index is a list position**

`BetaFallbackState` records which entry took over in the Claude SDKs' client-side refusal fallback middleware (beta). The index that it holds is a position in the fallback list, the ordered entries that the middleware tries after a refusal. As a result, a state used with a shorter fallback list raises an error. Keep this in mind when you store an index and later remove entries.